**Code review: a Python history store for the Claude API with preserved thinking**

The change under review saves assistant turns for later resumption. It targets Claude Sonnet 5.6, a model with preserved thinking, where altering earlier history can invalidate later thinking blocks and lead to a 400 error from the prefix check. Content blocks are plain Python dictionaries.

```python
def to_stored(content):
    kept = [b for b in content if b["type"] in ("text", "tool_use", "thinking")]
    return [b for b in kept if b["type"] != "thinking" or b["thinking"]]
```

**The allowlist loses blocks.** Any type the function doesn't recognize, `redacted_thinking` for example, disappears. Dropping unknown types changes what precedes every later block, and so does reordering, merging or splitting blocks.

**The emptiness filter is wrong.** A thinking block with empty text is complete, because its `signature` carries the reasoning in encrypted form. If every thinking block is skipped, Claude loses that reasoning. If only some are skipped, the result can be a gap. Each block records the one it followed, so the blocks after a gap become invalid. Deliberate omission is allowed only for the oldest blocks, the newest blocks or all of them, and whatever is left out stays out.

**Check the streaming path too.** A hand-written stream parser can discard a thinking block that never received text. The Claude SDK's stream helpers retain it.

Suggested replacement:

```python
def to_stored(content):
    return content
```

**Store the request side as well.** Resuming is nothing more than the next request in the conversation. Persist what was sent along with what was received, and replay exactly that: `system`, `tools` and the earlier `messages` need the values they had before the save.